**Questions and answers on controls in Numbers Game – Square**

Numbers Game – Square is a Claude marketplace plugin for accounting firms whose clients sell through Square. The answers below follow the plugin's listing.

*Does each client need its own Numbers Game login?*
No. The plugin is built for firms with many clients, and one Numbers Game login covers all the clients that the firm connects. Each Square location stays separate.

*Can something be changed in a client's Square account without review?*
Changes inside Square always appear as a preview first and go ahead only after the user confirms. This covers creating a customer, creating or cancelling an invoice, and starting, changing or cancelling a subscription.

*Who is unable to make changes?*
A firm viewer cannot change anything, and neither can a company that has been set to read-only.

*Which Square data does Numbers Game hold?*
The listing says that Numbers Game stores no Square customers, orders or payments. It reads them when the user asks and passes them to Claude. It retains only the firm's setup and a record of what was booked.

*What stops the same activity from being booked twice?*
The record of what was booked is kept for that purpose.

*How does the firm check the books against Square?*
It asks for a tie-out, a comparison of Square's totals with the amounts booked. The tie-out also reports what was held back and why.